**Q: To get a live transcript out of a Zoom meeting while it's running, I'd use the plugin's `scribe` skill, right?**

No, live access belongs to a different skill. In the partner-built Zoom plugin from Anthropic's knowledge-work-plugins repository, the cross-product reference skill `zoom-general` routes access to live audio, video and transcripts from meetings to `zoom-rtms`.

The `scribe` skill is for transcribing uploaded or stored media with AI Services Scribe. The dividing line is whether the media is live or already saved: a tool that reads a transcript during a meeting is routed to `zoom-rtms`, and a job that transcribes an uploaded media file is routed to `scribe`.